**My lookup for `mcp-atlassian` in the connector usage results finds nothing, though people use it daily. What am I missing?**

Search for `atlassian` instead. The connector usage endpoint of the Claude Enterprise Analytics API normalizes connector names across sources, so the name in the response can differ from the label that you know. These three spellings all map to one value:

| Name at the source | Name in connector usage |
| --- | --- |
| `Atlassian MCP server` | `atlassian` |
| `mcp-atlassian` | `atlassian` |
| `atlassian_MCP` | `atlassian` |

Match your lookups and dashboard labels against the normalized names that the endpoint returns. For these three variants, you don't need cleanup code of your own to merge them.